The moment a label-writing job finishes, a craft brewery's script rushes to save the conversation, because its developer assumes that the record disappears once the agent goes quiet.

No such race exists on Claude Managed Agents (beta). A session is a stateful resource: its transcript stays stored until the developer deletes it. This holds for a session that ran an outcome, the feature in which a grader checks the agent's work against a rubric and the agent revises. After the final evaluation, the session also retains the history of that outcome, so the developer can continue it as a conversation or start another outcome.

Cleanup is therefore the developer's job, and transcripts of finished label jobs remain until they are removed. Outcomes are not eligible for zero data retention (ZDR), except for self-hosted Managed Agents under Legacy ZDR.